`shared_line_group_policy` is the resource in the Zoom Phone OAuth scopes for shared line group (SLG) policies. The Zoom plugin's granular scopes reference in anthropics/knowledge-work-plugins lists four actions on it, each with an `:admin` or `:master` suffix. The update scope serves two endpoints: updating the policy and updating an SLG policy setting.

```
Add a policy setting           phone:write:shared_line_group_policy
Get the policy                 phone:read:shared_line_group_policy
Update policy or setting       phone:update:shared_line_group_policy
Delete an SLG policy setting   phone:delete:shared_line_group_policy
```